`claude-code` and `claude-code@latest` are the two Homebrew casks for Claude Code, and each tracks a different release channel. The `claude-code` cask follows the stable channel, which typically runs about a week behind and skips releases with major regressions. The `claude-code@latest` cask follows the latest channel and receives new versions as soon as they ship. Homebrew installations do not auto-update with either cask.